**Knowing which regulatory citations to check first**

A lawyer reading a regulatory digest needs a fast signal about which citations to verify. In Anthropic's claude-for-legal repository that signal is a label of origin on each item. Two labels, `[model knowledge — verify]` and `[web search — verify]`, mark material said to be more likely fabricated than tool-retrieved items, so it gets checked first. The others are `[user provided]`, `[CourtListener]`, `[Federal Register]`, `[<regulator> RSS]` or an MCP tool's name. The instruction to apply these labels, and never to remove or merge them, comes from the `reg-feed-watcher` skill in the regulatory-legal plugin.